**Design review: a room-booking MCP server for Claude Code**

An MCP server can expose tools (for taking actions and fetching data), resources (data such as a document), and prompts (saved messages). The draft under review proposes three items, and two of them need to change type.

**Draft item 1: booking a room as a prompt.** Change requested. A prompt is just a message and a resource is read-only, so neither can alter a booking. Every action has to be a tool, and this one should be `book_room`. A prompt can still ask for a booking, but a tool has to carry it out.

**Draft item 2: available rooms as a resource, because the data is read-only.** Change requested. Being read-only does not make data a resource. An attached resource reflects the moment the message was sent, and rooms are booked throughout the day. Claude needs current availability while it is booking, and it can call a tool whenever it needs fresh data. Make this the tool `find_available_rooms`.

**Draft item 3: event agendas as resources.** Approved. As with any resource or prompt, the developer writes a function in the server's code that returns the data or the message. Each agenda's function should return the agenda's current text, so that whoever attaches it gets the latest session times.

**General comment.** The draft assumes Claude sees a resource only when someone attaches it. In Claude Code, built-in tools let Claude list and read resources itself, and attaching simply ensures that Claude has the resource. Keep anything Claude shouldn't read out of resources.